**Does the baseline vs. single comparison in single-agent-loop-kit's support-desk example work out dollar costs on its own?**

No, you supply the prices. In the support-desk example of Anthropic's single-agent-loop-kit repository, the runbook compares the original router system (variant `baseline`) with the single-loop version (variant `single`), finishing with this command:

```bash
python3 ../../skill/scripts/compare.py .claude/hillclimb/support-desk baseline single
```

To see cost per task, add `--price-in` and `--price-out`, each given in dollars per million tokens for the model you ran. The token estimates Claude Code gives at its check-ins earlier in the runbook are not turned into money, since prices differ by model.